**Questions and answers: reading a query trace in the multi-document agents recipe**

The Claude Cookbook recipe "Multi-document agents" (published March 2, 2024) is a Python and LlamaIndex notebook configured with Claude Opus 5.5. It has one ReAct agent per city document and a top-level `query_engine` that chooses among them. Running `response = query_engine.query("What is the population of Toronto?")` shows output that includes these lines:

```
Retrieval entering Toronto: ReActAgent
Thought: I need to use a tool to help me answer the question.
Action: vector_tool
Action Input: {'input': 'What is the population of Toronto?'}
```

**What does the first line mean?** The query was handed to the Toronto agent. Each agent is reachable through a top-level node built as `IndexNode(text=wiki_summary, index_id=wiki_title, obj=agents[wiki_title])`, with `IndexNode` imported from `llama_index.core.schema`. Here `wiki_title` is the city name, `agents` is the dictionary of agents and `wiki_summary` is the node's description.

**What does that description say?** It tells the system to use the index for looking up specific facts about that city, and not to use it for analyzing multiple cities.

**Which tools could the agent have called?** It has two, both `QueryEngineTool` objects labeled with `ToolMetadata(name=..., description=...)`. The tool named `vector_tool` is described as useful for retrieving specific context from the document. The one named `summary_tool` is described as useful for summarization questions about it.

**How is the tool chosen?** The selected agent decides based on the query. A population figure is specific context, and the recipe expects `vector_tool` here, which is what the `Action` line shows.

**Where is the final text?** It is read from `response.response`. In this trace the answer gives Toronto's 2021 population as 2,794,356.